The Gusto plugin for Claude includes two tools related to the R&D tax credit, alongside its tools for payroll and people data. One is `check_rd_credit_qualification`, whose name refers to checking qualification for the credit. The other is `calculate_rd_tax_credit`, whose name refers to calculating it. Both are shown in the tool list on the plugin's Claude marketplace page.